The permission policies feature of Claude Managed Agents governs which calls can run across the agent toolset, MCP toolsets and custom tools. It is a beta feature on every model, and its required beta header is `managed-agents-2026-04-01`. Within the Managed Agents API, permission policies are always on. The available policy types are `auto`, `always_ask` and `always_allow`.